Each time a new language model comes out, a product manager fields the same question from her team: should we switch, and who decides? Anthropic's case study on the phishing-defense company Doppel shows one settled procedure. When a new model ships, an automated suite runs it against Doppel's golden datasets, which are collections of labeled examples kept for each main workload, and against its sealed holdout set, which models are never tuned against. The suite compares the new model's accuracy and cost with those of the current model, usually within a day. The comparison is automatic, but the decision belongs to a person: the machine learning engineer who owns that problem area makes the call on whether to switch.